**Say the lead messages a helper just as that helper is wrapping up. Is the redirect dropped? And does the helper have to call a tool to report back?**

No on both counts, in the Claude Cookbook's Python notebook "Multi-agent teams under latency pressure and budgets". When a helper's response stops with `end_turn`, the loop first drains its inbox on the `Hub`, the run's shared message store:

```python
mail = hub.drain(name) if report_to and resp.stop_reason == "end_turn" else ""
if mail:
    messages.append({"role": "user", "content": mail.lstrip()})
    continue
```

Anything that arrived while the helper worked becomes a new user message and the loop continues, so the redirect is handled. Once the helper finishes, its final text is posted automatically to the lead's inbox under "(final report)". Messages sent after that point are not delivered, since a finished agent reads nothing.